**List Report, Object Page and Flexible Column support in the Claude marketplace**

List Report, Object Page and Flexible Column are three layouts for SAP Fiori elements applications that one connector in the Claude marketplace says it supports. Someone planning to generate or adapt an application in any of these layouts with an AI coding assistant will find all three named in the same marketplace entry. That entry belongs to the SAP Fiori MCP Server.